Four codebases and two languages are covered by a tool that must convert a critique of an agent's bad answer into a concrete prompt edit, while being kept from producing prompts that pass the test cases yet fail on real work. Those demands are why Dan Galperin, CEO of healthcare software company League, told Anthropic that League's automatic prompt-rewriting system, built with Claude, should be understood as a small machine-learning system rather than a feature.